A member's `id` is the same in every organization the person belongs to, which simplifies ending their OAuth tokens across several Claude Enterprise organizations. A single `POST /v1/organizations/users/{user_id}/sign_out` request (Admin API, beta) leaves tokens for other organizations working. To end those too, send the request in each organization, authenticated with that organization's own key, and put the same `id` in the path every time.